Revenue growth, margins, cash flow and scenarios each get a required chart when Claude runs Anthropic's initiating-coverage skill. Revenue Growth Trajectory is chart_02, Gross Margin Evolution is chart_10, EBITDA Margin Progression is chart_11, Free Cash Flow Trend is chart_12, and Scenario Comparison (Bull/Base/Bear) is chart_14. Alongside the mandatory chart_03 on revenue by product and chart_04 on revenue by geography, these five form the Financial Performance group in Task 4 of the equity-research plugin's skill.